`data/ca.crt` is the certificate authority (CA) file that you read to print the CA fingerprint on a Docker Compose install of a Claude Enterprise MCP tunnel. On release 3.0.0 or later, run the following in the deployment directory, and on the first host if you added hosts:

```bash
sudo cat data/ca.crt | openssl x509 -noout -fingerprint -sha256 | cut -d= -f2 | tr -d : | tr A-F a-f
```

The result is 64 hexadecimal characters. Installs that use your own server certificate follow a separate command that reads the signing CA's `ca.crt`.